**Q: Can Claude export my Reader documents through Readwise, and how would I see where an export stands?**

A: It can, if you have added the Readwise plugin from the Claude marketplace. Two of the plugin's tools concern exports:

```
reader_export_documents
reader_get_export_documents_status
```

The export itself is done by `reader_export_documents`, which exports Reader documents. Checking on it is a separate job handled by `reader_get_export_documents_status`, which checks an export's status. Both names start with `reader_`, the prefix that the plugin uses for its Reader tools, and they are the last two entries in the tool list on the plugin's marketplace listing.